# Questions from Claude Console administrators about Managed Agents spend

These answers cover Claude Managed Agents, which is in beta.

**Do agent sessions get billed on a separate page?**
Session usage is counted in the organization's totals. It shows up on the Console's Usage page (`platform.claude.com/spending/api-usage`) and Cost page (`platform.claude.com/spending/cost`).

**Can I tell which agent consumed the tokens?**
Yes. On the Usage page, change **Group by** to **Agent**.

**I grouped by API key and found a row called "Managed Agents". We have no key with that name.**
That label marks the usage of a service account that Anthropic manages. Its ID begins with `svac_`. The **Account** filter on the Usage page offers the same account, identified there by its ID.

**Which sessions end up under that account?**
Those started with a workspace key and those started by a deployment. In the usage report of the legacy Usage and Cost API, they appear under `service_account_id`, and both `api_key_id` and `account_id` are `null` for them.

**Why is it missing from my list of service accounts?**
Anthropic creates it, one in every workspace where sessions run, and it is kept out of the list of service accounts that you create yourself. Calling the Admin API's service account endpoints won't return it either.

**How do I find out who launched a particular session?**
Open the Sessions page (`platform.claude.com/sessions`) and read the **Created by** column. That page lists each session in the workspace along with its status, agent, token usage, cost and creation time. The session viewer that opens from it is available only to Developers and Admins.